**Phase 2 of earnings-preview-single: Earnings Transcript Analysis**

Earnings Transcript Analysis is the second phase of the `earnings-preview-single` skill in the S&P Global plugin (anthropics/financial-services). The skill labels it mandatory and requires it to be complete before any of the report is written. Retrieval takes two calls. The first returns the `key_dev_id`, the identifier of the company's most recent completed earnings call, and the second uses that value to fetch the call's transcript:

```
get_latest_earnings_from_identifiers   # yields key_dev_id
get_transcript_from_key_dev_id         # takes that key_dev_id
```